**Q: I run a small company and keep our accounts with Qonto. Is there any way to work with that account from inside Claude?**

Yes. The Claude marketplace lists a Qonto plugin at claude.com/marketplace/plugins/qonto, with an "Add to Claude" link. Its tagline is "Manage your Qonto business finances from Claude." The listing calls the integration Qonto MCP and says that it brings your business account into Claude. After you connect it, Claude can browse your transactions, statements, and bank accounts, work with clients, quotes, and invoices, manage cards, and handle team expense requests. The listing adds that each action runs with the same access you already have in the Qonto app.